**First time setting this up! Can I create an Anthropic organization webhook endpoint with no events and pick them later? And do I choose the ID?**

No on both counts. For organization webhooks (beta, Claude API), a create request must list at least one event type in `enabled_events`, the array of strings that decides which events the endpoint receives. Anthropic sets `id`, which starts with `wep_`, along with `created_at` and `updated_at`. For your own labeling, use `name` and `description`, both optional strings.

```json
{
  "url": "https://example.com/anthropic-webhooks",
  "name": "Storage alerts",
  "enabled_events": [
    "external_storage.failed",
    "external_storage.recovered"
  ]
}
```

You can change the event list later by updating the endpoint through the Admin API, under `/v1/organizations/webhooks`.